**What a Slack channel needs before Claude Tag can fix bugs**

To fix a bug reported in Slack, Claude has to read the repository that holds the code and then open a draft pull request with its change. In Claude Tag, both abilities come from one connection on the Slack channel where the prompt is posted. That connection is required for bug-fix work, so check for it first. It is the code connection, and GitHub is an example of one.